To learn who competes with a site in organic (unpaid) search, how far their keywords overlap and which pages bring those rivals their traffic, a user can ask Claude through a marketplace plugin. These three tasks make up the competitor research feature in the listing for Ubersuggest, a plugin for search engine optimization research whose tools include one called `competitors`.